**I've seen the content and domain tools in the WordPress plugin for Claude. Am I right that a few others sit outside those two groups?**

Yes. Alongside its `wpcom-content-` tools and its domain tools, the WordPress plugin's listing in the Claude marketplace shows four more:

```
docs
wpcom-blocks-allowed
wpcom-change-account-currency
wpcom-checkout-url
```

Of these four, `docs` is the one whose name lacks the `wpcom-` prefix. The names of the other three refer to allowed blocks, changing an account's currency and a checkout URL. They belong to the same plugin that the listing presents with the tagline "Build & publish with WordPress".